The eligibility mark on a Claude Platform user profile, `efs_edc_20261119` in `policy_attestations`, tells Anthropic that you established an end customer's eligibility for zero data retention (ZDR). Clearing it doesn't stop that customer's requests from being sent with ZDR. To end ZDR for them, you stop sending their requests with ZDR yourself. After that, remove the mark only when the customer doesn't also have Enterprise Frontier Safeguards through you.